The example curl call for the beta Update a Memory endpoint on Amazon Bedrock sends three API headers: `Content-Type: application/json`, `anthropic-version: 2026-10-21` and `anthropic-beta: managed-agents-2026-04-01`. It authenticates with AWS SigV4 through `--aws-sigv4`, passes the access key ID and secret access key with `--user`, and supplies the session token in the `x-amz-security-token` header.

```bash
curl https://bedrock.$AWS_REGION.amazonaws.com/anthropic/v1/memory_stores/$MEMORY_STORE_ID/memories/$MEMORY_ID \
    -H 'Content-Type: application/json' \
    -H 'anthropic-version: 2026-10-21' \
    -H 'anthropic-beta: managed-agents-2026-04-01' \
    --aws-sigv4 "aws:amz:$AWS_REGION:bedrock" \
    --user "$AWS_ACCESS_KEY_ID:$AWS_SECRET_ACCESS_KEY" \
    -H "x-amz-security-token: $AWS_SESSION_TOKEN" \
    -d '{}'
```